**If the agent returns JSON that doesn't fit my schema, I have to catch that and ask again myself, right?**

Not with structured outputs in the Claude Agent SDK. You supply a JSON Schema describing the structure you need, and the SDK does the checking. It compares the agent's output with the schema, and when the two don't match it re-prompts the agent. The retries are limited, though. If the output still fails validation once the retry limit is reached, the run ends with an error result such as `error_max_structured_output_retries`, and there is no structured data to read. So you can skip writing your own re-ask loop, but your code does need to handle that error case.